**Headers of the beta Cancel a Message Batch endpoint**

The beta Cancel a Message Batch endpoint of the Claude API, `POST /v1/messages/batches/{message_batch_id}/cancel`, accepts three optional headers:

- `anthropic-version`, a string
- `anthropic-beta`, an array of `AnthropicBeta` values
- `anthropic-workspace-id`, a string

The curl examples for this endpoint set `anthropic-version: 2026-10-21`. The example for Claude Platform on AWS also sends `anthropic-workspace-id`, filled from the variable `$ANTHROPIC_AWS_WORKSPACE_ID`.